In its final step, the Common Room plugin's weekly-prep-brief skill has Claude compile a single document sorted by meeting date and time. The document opens with a week overview. That overview flags accounts with urgent signals (at risk, trial expiring, expansion opportunity), points out meetings that need special preparation or executive involvement, and gives the external call count with estimated time.